Setting `AWS_BEARER_TOKEN_BEDROCK` to your token lets the Anthropic SDK authenticate to Claude on Amazon Bedrock's `bedrock-runtime` endpoint with a bearer token, which is used instead of AWS credentials. The SDK reads the variable when it resolves credentials from the environment.

```bash
export AWS_BEARER_TOKEN_BEDROCK="your-bearer-token"
```

The variable is not the only route. An SDK client also accepts the token directly, for example `AnthropicBedrock(api_key="your-bearer-token", aws_region="us-west-2")` in Python.